**Writing the on-call runbook for our Security posture sync. If runs start failing, are events lost, and what should the job itself do?**

When a Compliance API request still fails after the standard error-handling retries, the job should end that run. The next scheduled run reads its whole 4-hour look-back window again, so it covers what the failed run left unread.

The length of the outage decides which job recovers the data. If runs fail or stop for longer than 4 hours, the short window no longer reaches back far enough, and the next daily re-read picks up the missed activities. That daily job is the same read loop over the Activity Feed with a 15-day window, so the runbook should confirm it is running.